A quiet session does not hold a self-hosted Claude Managed Agents (beta) worker forever. After 60 idle seconds by default, the polling command takes up its next work item, while `ant beta:worker run` shuts down. Time spent idle under a `requires_action` stop reason doesn't add to that clock. The `ant` CLI flag behind this is `--max-idle`; a value of `0` disables it. When `ant beta:worker poll` hands work to an `--on-work` script, it disregards the flag, which must then go on the `ant beta:worker run` command launched by that script.